A key with the `read:analytics` scope is what an Enterprise plan organization creates to read its per-user Claude reports programmatically. The role that creates it is the Primary Owner, who also turns on the **Analytics API** toggle. Both steps happen at claude.ai/admin-settings/api-access, the page labeled **Organization settings > API**. Together they enable the Claude Enterprise Analytics API, which covers Claude Code usage and isn't offered on the Teams plan.